A founder setting up a legal review plugin for her game studio is surprised to be asked about investors, since she expected questions only about the product. She wonders what the tool wants to know and why.

The questions come from Part 1 of the `cold-start-interview` skill in Anthropic's product-legal plugin (anthropics/claude-for-legal on GitHub), under "Company stage and funding posture." The first asks for the company's stage: pre-seed, Series A-D, pre-IPO, post-IPO / public, PE-owned (owned by private equity) or other. The second asks about investor-driven risk overlays, with board reporting, D&O (directors and officers) constraints and public-company disclosure gating given as examples. The skill asks about these overlays to the extent that they affect how the user calibrates risk, which is what the interview sets out to learn.